**Q: Some requests in my Claude batch came back as errors. My plan is to resend all of them unchanged. Any reason not to?**

Check the error type first, because some of them need fixing. For an `errored` result from the Claude Message Batches API, the TypeScript SDK puts the API error at `result.result.error.error`. A `type` of `invalid_request_error` signals a validation error, so correct the request before you retry. Any other type is treated as a server error that is safe to retry. With `client` as your `Anthropic` instance and `messageBatch` as the created batch:

```typescript
for await (const result of await client.messages.batches.results(
  messageBatch.id,
)) {
  if (result.result.type === "errored") {
    const apiError = result.result.error.error;
    if (apiError.type === "invalid_request_error") {
      console.log(`[${result.custom_id}] Fix, then retry`);
    } else {
      console.log(`[${result.custom_id}] Safe to retry`);
    }
  }
}
```